**When does Claude Desktop hit our usage endpoint?**

*I'm estimating traffic for `GET /api/oauth/usage` on our LLM gateway. What events make Claude Desktop call it?*

Plan for a request at each of these moments:

- Claude Desktop starts.
- The user comes back to the app.
- One of the limits has reset.
- The user opens **Settings > Usage**. That triggers an immediate request, followed by one every five minutes for as long as the page stays open in the active window.

Requests also follow Claude's replies, with throttling: no more than once a minute for a user at 75% or more of a limit, and no more than once every five minutes for anyone else. Users on a static API key or the `x-api-key` auth scheme generate no usage requests.